**133 tools, 18 domains, 14 resources, 6 prompts**

A total of 133 tools, grouped into 18 domains, is what one Claude marketplace plugin offers for working with devices, patches and policies over the Model Context Protocol (MCP). Alongside the tools come 14 MCP resources and 6 workflow prompts. The plugin with these numbers is Automox, the official Automox MCP server, which is packaged as a Claude Desktop Extension.